**Q: Someone on my team keeps saying "just use Mythos." Which Claude model is that, and can any API account call it?**

"Mythos" with no version number means Claude Mythos 5.2, and so does "Mythos 5.2". Its Claude API model ID is `claude-mythos-5-2`. Access is restricted, though: the model is available to verified organizations only. Check whether your organization is one of them before you write that ID into your code. If it is verified, `claude-mythos-5-2` is the right string. If it isn't, use Claude Fable 5.2 instead, whose ID is `claude-fable-5-2`. Fable 5.2 is also the model to choose when you want the most capable Claude model.